**Code review: an agent created on every request (Managed Agents, Rust SDK)**

The change under review put the following Anthropic Rust SDK code inside a request handler for a service built on Managed Agents, which is in beta on Claude Platform. The `toolset` variable holds an agent toolset built earlier in the handler.

```rust
use anthropic::types::beta::agents::AgentCreateParams;

let params = AgentCreateParams::builder()
    .name("Coding Assistant")
    .model("claude-opus-5-6")
    .build()
    .system("You are a helpful coding assistant.")
    .add_tool(toolset);
let agent_id = client.beta().agents().create(params).await?.id;
```

**The call shape is right.** `name` and `model` go on the builder, `.build()` yields the params, and `.system(...)` and `.add_tool(...)` are chained onto the result.

**No header is missing.** A reviewer asked where the beta header gets set. Methods under `client.beta()`, including `client.beta().agents()`, supply their own beta header, so nothing needs adding.

**The placement must change.** Agents in Managed Agents are persistent. The intended pattern is to create an agent a single time and then refer to it by ID, whereas this handler runs the create call for every incoming request and keeps `agent_id` only until it returns.

**Requested fix.** The preferred option is to remove creation from the service, define the agent and its environment as version-controlled files, and sync them with the `ant apply` CLI command. If the team needs creation to stay in Rust, move the snippet into a setup step, store the returned ID, and have the handler load that ID.